Claude Platform is the product used by a large North American transportation company featured on Anthropic's enterprise page. The company said: "Through using Claude, we've saved millions, which we have reinvested in upskilling our customer support agents. We've empowered our agents to focus on those more complex issues that really require human care." The page reported an 87% reduction in customer support time and teams that were 30% more accurate.